**Questions and Answers: Reading Compliance Settings and Their Types in the Claude API (Beta)**

*How does an organization retrieve its Compliance Settings?*

It calls Get Compliance Settings, one of the Claude API's beta organization endpoints. The request is `GET /v1/organizations/compliance_settings`.

*Which object says whether Access Transparency is on?*

That is the role of `BetaAccessTransparency`. The object is read-only, and its `type` is either `"disabled"` or `"enabled"`.

*What forms can `BetaComplianceSettingsState` take?*

There are two. A `BetaComplianceSettingsStateEnabled` object has `type: "enabled"`, and that field defaults to `enabled`. A `BetaComplianceSettingsStateDisabled` object has `type: "disabled"`, with `disabled` as the field's default.

*What does `BetaComplianceSettingsStateParam` consist of?*

It also has two alternatives, each with its own name. `BetaComplianceSettingsStateEnabledParam` carries `type: "enabled"`, while `BetaComplianceSettingsStateDisabledParam` carries `type: "disabled"`.

*Do these types use the same values?*

Yes. All three express their state through a field called `type`, and the only two strings involved are `"enabled"` and `"disabled"`. A disabled value looks like this for any of them:

```json
{ "type": "disabled" }
```

*If the values match, how are the types told apart?*

They differ in name and in how they are defined. `BetaAccessTransparency` is a single object whose `type` allows either string, and it is the one marked read-only. `BetaComplianceSettingsState` and `BetaComplianceSettingsStateParam` are each a choice between two separate objects, where every object has one fixed `type` value.